**Why Managed Agents sessions remain after working with Claude Code**

Managed Agents sessions that are still there after you finish working on them through Claude Code have been left alone on purpose. Archiving or deleting them waits until you ask for it. This behavior was reported on October 14, 2026, in Claude Code 2.1.300, as a change to the `claude-api` skill.